**Grouped count queries in tres-erp-rule-suggestions**

The `tres-erp-rule-suggestions` skill in the TRES Finance plugin for Claude Code builds its transaction profile from `subTransaction` queries that group by one or more fields and count IDs. The financial-actions query shows the pattern:

```graphql
query {
  subTransaction(
    groupBy: ["type"]
    aggregations: [{field: id, function: COUNT, alias: "count"}]
    aggregationLimit: 50
  ) {
    groupedAggregations { groupKey results { alias value } }
  }
}
```

The `groupBy` fields and `aggregationLimit` vary between queries. The tag, asset-class, and wallet-by-asset-class queries additionally request `aggregationPageInfo { hasNextPage totalCount }`.